Being on today's list isn't the test for a customer you already serve with zero data retention (ZDR) through Claude Platform. The moment that counts is when you first served them that way: eligible then means still eligible now, unless Anthropic tells you differently. With Claude Opus 5.6, look instead at the first time you serve them with ZDR on or after February 1, 2027, because they must be eligible at that point. A later removal from Anthropic's ZDR eligibility list doesn't undo the status.